When several active organizations share one billing account in Claude for Government, the spend of every one of them began counting toward the credit figures that each organization sees on its Analytics page. Release 2026.12.16.1 made this change, and the figures it applied to were the credit burndown and the days remaining.